Shell variables meant for a client can leak into the server when you run self-hosted Claude Managed Agents on Docker Compose. The `ant` CLI needs `ANTHROPIC_BASE_URL` and `ANTHROPIC_API_KEY` pointed at your server. Compose, however, passes those values on to the server if `docker compose up` runs in that same shell, which makes the server call itself rather than the Claude API. The remedy is two terminals opened in one `compose` directory: a first for all `docker compose` commands and a second for `ant`.